**Our finance team bills Claude Code usage back to departments with a markup. I heard the pricing multiplier can go above 1 now. Is that right?**

That's right. Claude Code 2.1.271 added support for a `multiplier` above 1, with an upper limit of 10. It is supported in two places: the `modelPricing` managed setting and the `pricing` block of the Claude apps gateway. The stated purpose matches your case, namely marked-up internal chargeback rates, where an organization bills its own teams at more than the base rate. Keep the markup within the ceiling, since support for `multiplier` extends only as far as 10.